**Q: Setting up a fresh laptop to prototype with Claude Models on Google Cloud (Google managed). Will any Google Cloud project do, and is there local tooling to install?**

**A:** The project has to be one that can use Agent Platform, because Google runs Claude Models on Google Cloud (Google managed) as part of Agent Platform. Google Cloud's page titled "Anthropic Claude models on Agent Platform" gives the setup steps.

On the laptop, install the gcloud CLI, Google Cloud's command-line tool, which is required for local development. It also supplies the login commands you will use afterward, such as `gcloud auth application-default login` for SDK credentials and `gcloud auth login` for cURL work.

Those two items are only part of the checklist. The calling identity also needs Google Cloud credentials and an IAM role that includes `aiplatform.endpoints.predict`.